**Remote session list says my project ID isn't valid. What does that mean?**

*Q: Calling the Claude Compliance API, `GET /v1/compliance/apps/sessions/remote` with `project_ids[]`. Got a 400. Retry?*

No, fix the request first. On the remote session list (remote sessions are the ones that run in the cloud), a `project_ids[]` filter that the endpoint cannot apply returns HTTP 400 with `error.type` set to `invalid_request_error`. When the problem is a malformed value, the message reads:

```text
project_ids[] holds a value that is not a valid project id.
```

Correct the value in the array, then resend. In your error handling, branch on the status code and `error.type`, which are part of the API contract. The message text is useful for diagnosis but might be reworded over time.